Fewer than 6 categories is the one condition under which a pie chart is acceptable for showing how parts add up to a whole. With 6 or more, the advice is to avoid the pie, and the recommended forms for such composition data are a stacked bar or an area chart. This guidance is given to Claude by create-viz, the visualization skill of the Data Analyst plugin that Anthropic publishes in its knowledge-work-plugins repository.